**Claude Desktop is on 20.12914.0, which should remember approvals, but my Code session prompts on every Outlook draft. What should I check?**

Two cases keep the prompt on every call to a local Microsoft 365 connector write tool in a Code session. The first is a session on an SSH host that runs a Claude Code version earlier than 2.1.301. The second is a `toolPolicy` (the administrator's per-tool approval setting in the connector entry) that allows the tool only by a wildcard, like this one:

```json
{
  "toolPolicy": {
    "outlook_*": "allow"
  }
}
```

The wildcard case also affects tasks: there, the longest approval that the prompt offers is **Allow for this task**, which covers the tool only for the rest of that task.